Reviewing gateway logs, an operations analyst saw traffic from the desktop app but nothing from colleagues who used Claude inside Microsoft 365. He had assumed that one setting would route everything through the gateway.

In Claude Desktop on 3P with Microsoft Foundry as the third-party provider, `inferenceFoundryBaseUrl` sends the Claude and Code tabs through a gateway you operate, in place of `https://<resource-name>.services.ai.azure.com/anthropic`. The Claude add-in for Microsoft 365 does not apply that key yet, so it keeps calling the Microsoft Foundry resource endpoint directly, which explains the gap in his logs. If the add-in must also pass through the gateway, that routing is a separate setup, covered under "Route Foundry direct through your own gateway" in the add-in's setup guide.